**Is the AI Fluency course on Claude Academy one of those explainers about how AI technology works?**

Not mainly. Claude Academy's course "AI Fluency: Framework & Foundations" puts its focus on developing meaningful collaboration between people and AI, rather than just teaching about AI as a technology. It does include key technical concepts alongside practical ones, but its central subject is how a person works together with an AI system. If your goal is to get better at collaborating with an assistant such as Claude, Anthropic's AI assistant, this course addresses that need. Someone expecting only an account of the underlying technology should know that human-AI collaboration is the main theme.